Besides oversized PDFs, `content_too_large` covers a second case in Claude's web fetch tool: content that is not text, HTML or PDF, a ZIP file being one example. When the Claude API estimates that such content won't fit in what remains of the context window, the fetch result can be this error. One exception exists. The check is skipped for fetches made from dynamic filtering, the feature of `web_fetch_20260209` and later in which Claude writes and runs code to filter fetched content before it enters context.